**Q: How much report-writing time does Quillit save?**

A: Up to 80%, according to Anthropic's case study on Quillit, the Civicom product that uses Claude for qualitative market research. The case study says Quillit reduces report writing time by up to 80% for its clients, and one passage phrases the figure as "over 80%." It calls these time savings the most dramatic benefit since Quillit integrated Claude. One client quoted in the case study said, "Creating the AI reports was so easy."